**Our team keeps copying custom commands and hooks between machines by hand. Does Claude Code have some packaged way to share this stuff?**

Plugins are built for that. The plugin system was released in Claude Code 2.0.12 on October 9, 2025, to extend Claude Code with custom commands, agents, hooks and MCP servers from marketplaces. For managing plugins, the release provided `/plugin install`, `/plugin enable/disable` and `/plugin marketplace`. Plugin authors got `/plugin validate`, which checks a plugin's structure and configuration. The piece aimed at team collaboration was `extraKnownMarketplaces`, which gave repository-level plugin configuration. Documentation for plugins is at https://code.claude.com/docs/en/plugins.